**I've set `ANTHROPIC_DEFAULT_OPUS_MODEL` for Claude Code on Microsoft Foundry. Our teams use a mix of Fable, Opus, and Sonnet. What else does each need so flagged requests fall back?**

Automatic fallback, which re-runs a request flagged by a safety classifier on another model, needs one more step per session model. The steps are the same on Microsoft Foundry, Amazon Bedrock, and Google Cloud's Agent Platform:

* **Fable models**: set `ANTHROPIC_DEFAULT_FABLE_MODEL` to your Fable model ID.
* **Opus 5 or later**: start the session with the full model ID, and make sure `ANTHROPIC_DEFAULT_OPUS_MODEL` holds a different Opus model's ID.
* **Sonnet 5.5 or later**: start the session with the full model ID, and set `ANTHROPIC_DEFAULT_SONNET_MODEL` to another Sonnet model's ID for flagged requests to re-run on.

Each fallback model needs a context window at least as large as the session's.